Two sessions in Hana's tutoring app went quiet at about the same moment. One had finished explaining a chemistry problem, and the other had hit error after error and given up. Her code showed both students the same "Ask another question" box.

Hana runs these sessions on the Managed Agents beta of the Claude API, where a paused agent produces a `session.status_idle` event, available from `GET /v1/sessions/{session_id}/events`. The event's `stop_reason.type` separates her two cases.

`end_turn` means the agent completed its turn naturally and is ready for the next user message, so the normal prompt box is right. `retries_exhausted` means the turn ended either because repeated errors used up the retry budget or because an error escalated to `retry_status: 'exhausted'`. For that value Hana can tell the student the answer did not finish, and look through the session's `session.error` events for the cause.